**Why a 30 MiB upload can arrive as a 40 MiB request (Inference hooks)**

About 40 MiB is the size that an AI security server can see for a single upload under default settings in Claude Enterprise's Inference hooks, where file checks are in beta. The file frame that includes a file runs roughly one third bigger than that file, and the default cap on files is 30 MiB. Frames that omit the file stay small. An Owner can shrink content-bearing file frames, though not the prompt frames that carry transcripts, by lowering the setting **Largest file size (MB)**.